**I'd like to tie together all the Claude calls from one support chat in my traces. Is it fine to use the customer's email address as the key?**

Use the conversation ID option, but don't use the email address. The Anthropic SDK's OpenTelemetry option `conversation_id` links several calls into one conversation by writing your value to `gen_ai.conversation.id`. It has no default, so you supply the ID yourself.

The ID is exported in both content modes, `metadata_only` and `content`. For that reason, keep personal data and secrets out of it and pick a value such as `conv_42`.

Python names the option `conversation_id`. TypeScript, Java and PHP name it `conversationId`, C# uses `ConversationId`, Go uses `option.WithOpenTelemetryConversationID()`, and Rust uses `.conversation_id()`.